**The evaluations-first rule for Agent Skills**

The evaluations-first rule concerns the order of work when authoring an Agent Skill, a `SKILL.md` file with optional supporting files that Claude reads when the Skill becomes relevant. Under this rule, the author creates evaluations before writing extensive documentation. Evaluations are test scenarios that measure how well the Skill works. Building them first ties the Skill to real problems. It keeps the author from documenting imagined problems or anticipating requirements that might never materialize.